**Do I need cleanup logic for half-created sessions when `initial_events` fails validation?**

No, a validation failure leaves nothing behind. Claude Managed Agents validates a session's `initial_events` array (the events sent along with the create request) on an all-or-nothing basis. If any single event fails, the whole create request is rejected and no session is created, so there is no partial session holding the valid events.

Suppose you send two `user.message` events followed by a `user.define_outcome` that lacks its `rubric`. The request returns 400, and the two valid messages are not delivered anywhere. Fix the faulty event and resubmit the complete list, including the events that were fine the first time.